**Q: Am I right that in riv2025-long-horizon-coding-agent-demo the agent infrastructure runs on IAM roles, but the Canopy API itself has no authentication?**

Yes on both counts. In Anthropic's archived riv2025-long-horizon-coding-agent-demo, the harness, which is the system that runs the agent, uses AWS IAM throughout. The AgentCore container uses the `claude-code-agentcore-role` IAM role. GitHub Actions uses OIDC with a dedicated IAM role that is configured in the CDK stack. Canopy, the app that the agent generates, uses API Gateway without auth because it is a demo app. The repository's README also tells anyone adapting the code to review the IAM policies against their own threat model before deploying to an account that holds real workloads or data.